A private equity associate receives a colleague's workbook and can't tell which tab drives which. The 3-statement-model skill, from the model-builder plugin in Anthropic's anthropics/financial-services repository, has Claude work this out before populating anything. Claude uses Excel's Trace Precedents/Dependents (Formulas → Trace Precedents) to understand how cells relate, and checks Formulas → Name Manager for named ranges, which are labeled cells or ranges that may control key inputs. It then maps the template's flow by identifying which tabs feed others, for example Assumptions → IS → BS → CF, meaning assumptions into the Income Statement, then the Balance Sheet, then the Cash Flow Statement. Claude also notes any supporting schedules and how they link to the main statements, and documents the template's specific line items and structure before entering data.